**Where does the workspace ID go when sending Managed Agents session events on Claude Platform on AWS? I don't see a slot for it in the URL.**

It goes in a header. Anthropic's example for the beta Send Events endpoint on Claude Platform on AWS names the workspace like this:

```bash
-H "anthropic-workspace-id: $ANTHROPIC_AWS_WORKSPACE_ID"
```

The URL, `https://aws-external-anthropic.$AWS_REGION.api.aws/v1/sessions/$SESSION_ID/events`, holds only the region and the session ID, which is why you found no place for it there. Put your workspace ID in the `ANTHROPIC_AWS_WORKSPACE_ID` environment variable and keep the double quotes so the shell expands it. Google Cloud (Anthropic managed) handles this differently: its example places the workspace ID in the URL path.